An associate under deadline asks Claude for a quick share valuation although nobody has built the company's forecasts yet. He would accept rough stand-in figures for now.

The initiating-coverage skill, in the equity-research plugin of Anthropic's anthropics/financial-services repository, rules this out. Its instructions for Task 3 (Valuation Analysis) carry the warning "CRITICAL: DO NOT START THIS TASK UNLESS TASK 2 IS COMPLETE". Task 2 is Financial Modeling, and the valuation needs its model: projected income statements, projected cash flows, revenue and EBITDA forecasts, and the unlevered free cash flow inputs for the DCF. Starting without it results in incomplete work.

When Task 2 is not complete, Claude is told to stop immediately, inform the user that Task 2 must be completed first, and neither proceed nor create placeholder valuations. The associate's route to a valuation is to run Task 2 and then return to Task 3.